**Carrying a computer use agent over to Claude Fable 5.2**

An agent that uses computer use needs several edits before it runs on Claude Fable 5.2 outside Amazon Bedrock, where its old `computer_20251124` entry is rejected with a 400 error. Remove the beta header, strip `name` and the display dimensions from the `tools` entry, and adapt the agent loop. The entry's type changes too, leaving this in the request body:

```json
"tools": [{"type": "computer_toolset_20260801"}]
```

The new declaration is the `computer_toolset_20260801` toolset.